**A tight output limit copied from a Q&A bot**

A developer reuses request settings from a bot built for one-line answers, then adds threshold compaction (beta on the Claude API) to support long sessions. The low output cap now constrains something new. The summary that the API writes at the token trigger falls under the same limit as the visible reply, so a long summary would not fit. The parameter to raise is `max_tokens`, and Anthropic's own compaction examples give it the value 16000.